A developer building a lab-notebook assistant for a chemistry department knows which approval behavior she wants but not where it goes. Her first draft puts the bare string `"always_ask"` next to the model name.

Claude Managed Agents (beta) expresses a permission policy as an object with a `type` field, and it belongs inside the agent's `tools` configuration when you create the agent. Placed in a toolset entry's `default_config.permission_policy`, it applies to that toolset's tools. With the Python SDK:

```python
agent = client.beta.agents.create(
    name="Notebook Assistant",
    model="claude-opus-5-6",
    tools=[
        {
            "type": "agent_toolset_20260401",
            "default_config": {
                "permission_policy": {"type": "always_ask"},
            },
        },
    ],
)
```

The `type` takes `always_ask` (each call waits for approval), `always_allow` (no check), or `auto` (the server allows, denies, or asks). An `mcp_toolset` entry accepts a policy in the same position.